A graduate student has a research questionnaire in circulation, and the answers matter more to him now than the form's design. He asks whether Claude can reach the responses themselves, or only help with writing questions.

The Jotform connector for Claude has four tools for submissions, which are the completed responses to a form. Its marketplace listing names them:

```
create_submission
list_submissions
export_submissions
analyze_submissions
```

Their names cover creating, listing, exporting and analyzing submissions. They sit alongside the listing's statement that users can view submissions in real time, filter responses using natural language and uncover recurring themes. In practice he phrases the request as a sentence, in the manner of the listing's example: "Analyze submissions from my employee evaluation form and highlight recurring strengths and improvement areas." He swaps in his questionnaire and the themes he is studying.